**The default `model` of the Claude Security GitHub Action**

The `model` input of the Claude Security GitHub Action selects the model that runs the scan. Its default is `fable`, and Fable is the model Anthropic recommends. According to Anthropic, Sonnet 5.5 or Opus 5.5 also performs well on smaller pull-request scans, and either may be a worthwhile tradeoff for development speed. Anthropic still recommends a final scan on Fable before merging whenever possible.